The tech news articles behind the chatbot in the Claude Cookbook's Claude and MongoDB RAG tutorial (March 2024) need a database and a collection to be stored in. With a MongoDB Atlas cluster already created, you go to that cluster's page and use the "+ Create Database" button to make both. The tutorial's Python code expects specific names, so call the collection `hacker_noon_tech_news` and the database `tech_news`.